**Moving from WSL1 to WSL2 for Claude Code's Bash sandboxing**

A Linux distribution on WSL1 has to move to WSL2 before Claude Code's Bash sandboxing, the feature that restricts the writes and hosts of Claude's shell commands, can be used there. The move takes two commands. In PowerShell, the first one reveals what your distribution is called, and the second one takes that name in place of `<distribution>`:

```powershell
wsl -l -v
wsl --set-version <distribution> 2
```

These steps are the remedy when the `/sandbox` command reports `Sandboxing needs WSL2`.